A ski-rental kiosk agent sends Claude its inventory tools plus two blocks of instructions, a fitting guide and a rental policy, and none of it changes between customers. The Go developer looks for separate switches to get the tools and the instructions reused.

One marker covers both. Prompt caching in the Claude Go SDK is set on blocks: `System` has the type `[]anthropic.TextBlockParam`, and each block has a `CacheControl` field. Setting it on the last system block caches the tools and the system prompt together.

```go
System: []anthropic.TextBlockParam{
    {Text: fittingGuide},
    {Text: rentalPolicy, CacheControl: anthropic.NewCacheControlEphemeralParam()},
},
```

Here the rental policy is the final block, so it carries the marker. `anthropic.NewCacheControlEphemeralParam()` gives the default lifetime of 5 minutes. Whether the cache is being hit shows in `resp.Usage.CacheCreationInputTokens` and `resp.Usage.CacheReadInputTokens`.